**As an analyst I need to know what's behind a number. Does every figure in the prospect-intake handoff from Claude for Financial Advisors come straight off a statement?**

Not necessarily. The analyst handoff template's third section, Inferred vs. Read, records the origin of each figure (an account, holding or value) as one of three kinds. A figure can be read off a file, in which case the file is cited. It can come from a tool's record of a conversation, with the tool and the conversation date named. Or it can be inferred, which requires an explanation of how.

```
| Figure | Source |
|---|---|
| [account/holding/value] | [read off file — cite file] / [from [tool]'s record of the [date] conversation] / [inferred — explain how] |
```